Better type safety and automatic schema handling are why the Node/TypeScript guide in Anthropic's mcp-builder skill rules out certain calls in an MCP (Model Context Protocol) server on v1 of the TypeScript SDK. Code that uses `server.tool()`, `server.setRequestHandler(ListToolsRequestSchema, ...)` or manual handler registration relies on old, deprecated APIs. Under the heading "Use Modern APIs Only", the guide names the replacements as the `register*` methods: `server.registerTool()`, `server.registerResource()` and `server.registerPrompt()`.